bands.yaml is the example of version-controlled config that defines response tiers in the "closing the loop" play of Anthropic's AI-native SDLC playbook. Tiers are set in standard deviations (σ) from a metric's baseline. At 1σ the detection script only logs. At 2σ it invokes Claude read-only to diagnose. At 3σ Claude may act, though only by opening a PR into the review gate or triggering a pre-approved runbook. The sample monitors CI test failure rate:

```yaml
metric: ci_test_failure_rate
baseline: rolling_30d
rules: western_electric
tiers:
  1sigma: { action: log }
  2sigma: { action: diagnose,
            tools: "Read,Grep,Bash(gh run view *)" }
  3sigma: { action: propose,
            routes: [pull_request, runbook:rollback-deploy] }
```